# Two starting tool layouts compared

A team building a research agent on the Claude API plans to add tools during conversations with the beta `inline-tools-2026-09-15`. A tool marked `defer_loading: true` is a deferred tool, and the team must decide how many of its initial tools to defer.

**Layout A: everything deferred.** Each entry in `tools` has `defer_loading: true`. Such a request is a 400 unless it sends the `inline-tools-2026-09-15` header and also has a `tool_addition` block somewhere in `messages`. Even when both conditions hold and the request succeeds, the first tool defined by value (its full definition sent inside a message) costs one full cache miss.

**Layout B: at least one tool not deferred.** One entry is left non-deferred, and a tool search tool counts for this purpose. This is the recommended setup. The all-deferred 400 and its one-time cache miss do not apply.

The team picks Layout B and settles where the remaining deferrals go:

- A tool known at the first request belongs in `tools` with `defer_loading: true`, to be shown later by reference.
- A tool that only becomes known later is added by value, and it may set `defer_loading: true` inside its `definition`.

Two habits apply under either layout. Names are assigned carefully, because reusing a name for a different type of tool is also a 400. Changes are only ever appended as `role: "system"` messages: adding, redefining or withdrawing a tool this way moves nothing that was already sent, so preserved `thinking` blocks from earlier turns keep verifying. Going back to reword or remove a definition message would be an ordinary edit to the history.